The cim-builder skill, from Anthropic's Investment Banking plugin, says that the investment highlights in a Confidential Information Memorandum (CIM), its key selling points, should address the three things every buyer cares about: growth potential, margin profile and defensibility. The skill also notes that the CIM sets expectations on valuation, and for that reason its narrative should support the asking price.